**`subject_claim: oid` for Microsoft Entra ID**

`subject_claim: oid` is the setting to add to a self-hosted Claude Managed Agents issuer entry (under `auth.issuers` in the settings file) when the identity provider is Microsoft Entra ID.

```yaml
subject_claim: oid
```

Entra ID issues a person a different `sub` in each client application. With the default configuration, the server would therefore record one person as several resource creators, and this setting prevents it.